**Q: I'm new to this. What's the overall sequence for getting Bash sandboxing going in Claude Code?**

There are three steps. First, choose one of the two sandbox modes, regular permissions or auto-allow. The mode sets how often Claude Code asks you to approve sandboxed commands. Second, turn sandboxing on, either for one project with the `/sandbox` command or across projects by adding this to `~/.claude/settings.json`:

```json
{
  "sandbox": {
    "enabled": true
  }
}
```

Third, check it with two test commands. In the Manual permission mode, from a project folder other than your home folder, ask Claude to run these, and decline any unsandboxed retry:

```bash
touch ~/sandbox-probe
curl --noproxy '*' https://example.com
```

Both commands should fail when the sandbox works. If you use auto mode, restart Claude Code after turning sandboxing on.